Conditional configuration, as the plugin-dev toolkit calls it, lets a Claude Code plugin's MCP (Model Context Protocol) entry switch servers by reading the URL from an environment variable:

```json
{
  "api": {
    "type": "http",
    "url": "${API_URL}",
    "headers": {
      "Authorization": "Bearer ${API_TOKEN}"
    }
  }
}
```

The variable gets a different value in each environment. The example sets `API_URL=http://localhost:8080/mcp` for development and `API_URL=https://api.example.com/mcp` for production.